Having written her last tool, a freelance programmer reaches the bottom of her MCP server file and needs the lines that actually start it. For now it runs on her laptop, and later a client wants to reach it over the network.

The Python guide in Anthropic's mcp-builder skill lists two main transports, meaning the mechanisms by which the server communicates, for FastMCP, the high-level framework in the MCP Python SDK. The default is stdio, meant for local tools and started with no arguments:

```python
if __name__ == "__main__":
    mcp.run()
```

The second is Streamable HTTP, meant for remote servers. It is selected with the `transport` argument, and the guide's example also sets a port:

```python
if __name__ == "__main__":
    mcp.run(transport="streamable_http", port=8000)
```

She can use `mcp.run()` on the laptop and switch to the second call for the remote deployment.